Research is a Claude feature that can be used to learn more about products and materials before committing to a purchase. In a kitchen renovation, a user might point Research at the quartz countertop brands in a mid-range package and ask what contractors say about installation issues, whether staining or etching complaints are common after a few years, and whether any of the brands have had quality problems or recalls.